# Finishing cut-off turns with `betaAutoResumeMiddleware` (Anthropic TypeScript SDK)

A response from the Claude API can stop before the model has finished its turn. Three causes are reaching `max_tokens`, hitting the server timeout and stopping with `pause_turn`. The beta helper `betaAutoResumeMiddleware` in the Anthropic TypeScript SDK covers all three: it resumes the turn and hands back all the output as one response, so a single call returns the whole turn.

The middleware is installed on the client:

```ts
import Anthropic, { betaAutoResumeMiddleware } from '@anthropic-ai/sdk';

const client = new Anthropic({ middleware: [betaAutoResumeMiddleware({ maxResumes: 3 })] });
```

It belongs directly in the `middleware` array. Wrapped inside another middleware, it leaves threads unable to resume, and tool runners ignore its limits.

## Limits

The options are `maxResumes`, `shouldResume` or both together. When a limit is reached, the caller receives the turn as it stands. A message thread, the beta helper that keeps a conversation on the server, resumes its turns within these same limits. A tool runner, the loop created by `toolRunner()`, stops at a turn that reaches them.

## Per request and per turn

One turn can now span several requests. `max_tokens` and `timeout` apply to each of those requests and do not cap the whole turn. The `usage` figure is the total for the turn. When more than one model served the turn, `usage` describes only the last model, and `usage.iterations` covers all of them.

## What it skips

Requests that set `thread`, calls to `countTokens()` and batches are outside its reach. They also do not receive the `resumption-2026-10-08` beta from the middleware, so any of them that needs the beta must list it in `betas`.